Webhooks in Claude Managed Agents deliver lifecycle events for seven kinds of object: sessions, vaults, agents, deployments, deployment runs, environments and memory stores. They are documented at `/managed-agents/webhooks`. Webhooks serve as an alternative to polling the API or streaming events, which suits unattended deployments, such as a scheduled deployment that starts sessions on a cron schedule with nobody watching.